# Letter to the team that runs our API gateway

Hello,

Our agent calls `claude-fable-5-1` on the Claude Messages API through your gateway, and we think one request header isn't surviving the trip: `anthropic-beta: thinking-binding-controls-2026-08-01`.

Some background. This model has preserved thinking, and its earlier thinking blocks must pass a prefix check, which fails when content before a block has changed since Claude wrote it. We send that beta header with this setting on every request:

```json
{"thinking": {"type": "adaptive", "block_binding": {"prefix_mismatch_behavior": "error"}}}
```

Together they turn any prefix check failure into a 400 error, whichever model handles the request.

A proxy or library that removes the header shows up in two ways. One is a "bound to a different conversation" error that still includes this sentence:

```text
That setting requires the `thinking-binding-controls-2026-08-01` value in the `anthropic-beta` header.
```

The other is a separate error ending `block_binding: Extra inputs are not permitted`. That one can also mean thinking is off, but ours is `"adaptive"`, and it is the error we received.

The header matters to us for two more reasons. First, our tests depend on it. A run without it proves nothing where the model might let failing blocks through with no error, just as a run proves nothing when the session held no thinking blocks, the code strips all thinking, or the model lacks preserved thinking. Even a proper clean run only vouches for the blocks checked in the sessions we ran.

Second, our monitoring depends on it. Reasoning can vanish silently through `"drop_block"`, a batch item, a model switch, or a move to another account, and with the header each of those leaves an entry we can log. The fifth route, code that sends no thinking back, leaves none, so we check ourselves that requests contain `thinking` blocks.

Could you compare what the gateway forwards with what we send?